A library catalogue backend written in Java runs on hosts where SPIRE Agent identifies every service. Its developer wants catalogue summaries from the Claude API using that identity, but the token-provider examples he knows are in Python and Go.

Workload Identity Federation offers a file route for other SDK languages, and it is the route for Java, whose SDK doesn't accept a token provider. It takes three steps:

1. Fetch the JWT-SVID, the signed token holding the workload's SPIFFE ID, with the runtime's SPIFFE Workload API client or by running `spire-agent api fetch jwt`.
2. Write the token to a file.
3. Set `ANTHROPIC_IDENTITY_TOKEN_FILE` to that file's path.

He also sets `ANTHROPIC_FEDERATION_RULE_ID`, `ANTHROPIC_ORGANIZATION_ID`, `ANTHROPIC_SERVICE_ACCOUNT_ID` and `ANTHROPIC_WORKSPACE_ID`. The Anthropic SDK rereads the file on every token exchange, so it picks up whichever token was written most recently.